`/analyze-bond-basis` is a command in the LSEG Financial Analytics Plugin, a partner-built plugin kept in Anthropic's GitHub repository anthropics/financial-services. The command analyzes the bond futures basis. It prices the future, identifies the cheapest-to-deliver (CTD) bond, computes gross basis, net basis and the implied repo rate, and then assesses basis trade opportunities. Its definition is the file `plugins/partner-built/lseg/commands/analyze-bond-basis.md`.